Code review serves as the high-freedom example in Agent Skill authoring, where Claude receives general direction in text:

```markdown
## Code review process

1. Analyze the code structure and organization
2. Check for potential bugs or edge cases
3. Suggest improvements for readability and maintainability
4. Verify adherence to project conventions
```

No exact script is prescribed, because decisions depend on context and heuristics guide the approach. The matching image is an open field with no hazards, in which many paths lead to success and Claude is trusted to find the best route.